To work out why Anthropic's Compliance API reports a file as missing, ask questions in a fixed order and stop at the first yes. Did the ID come from `generated_files`? Then the originating chat is the thing to look up. Does it begin with `claude_proj_file_`? Then the project's attachment list is the place to search. Does it begin with `claude_file_`? Then the Activity Feed has the evidence, in recent `claude_file_uploaded` or `claude_file_deleted` entries and in a `claude_chat_deleted` entry for the file's chat.